# Reviewing, Tracking and Fixing: Three Commands in Windsor.ai for Social Ads Compared

The Windsor.ai for Social Ads plugin for Claude can alter live advertising. By Windsor.ai's own description in its marketplace listing, a user can set budgets, bids and targeting with it, and can pause or enable campaigns, ad sets and ads. Three of its slash commands examine spending, and they differ in what they look for and in what happens afterward.

**`/optimization-review` proposes changes.** It reviews every connected ad account in read-only fashion and finishes with a numbered list of proposed changes. The listing calls it "safe to run as a scheduled task because it never applies anything."

**`/pacing` tracks spend against budget.** It shows month-to-date ad spend compared with budget for every connected account, client or brand. Its output also identifies the ones projected to over-spend or under-spend.

**`/wasted-spend` finds a problem and can fix it.** It searches all connected ad platforms for spend that is not converting. The fix comes with a condition: it is made only after the user approves.

The sharpest contrast lies between the first and third commands. With `/optimization-review`, the result is always a list and no change is applied, which is the reason Windsor.ai gives for its suitability as a scheduled task. With `/wasted-spend`, the work can end in an actual fix, and the user's approval has to come first. The `/pacing` command answers a separate question, which is how the month's spending so far stands against the budget.